A working folder in Claude Cowork is the folder on your machine that Claude reads from and writes to. For a design spec, drag in the files you'll use, such as exported Slack threads, meeting notes and screenshots, then point Claude at the folder. Claude reads those files and writes the assembled spec back to the same folder. With all the context in one place, threads, notes and screenshots carry equal weight.